**Before swapping a group-wide secret**

A construction holding company has one script that lists groups across all its regional organizations, using a single old secret. The developer plans to generate a successor in claude.ai.

That secret is an Admin API key, a credential for managing and reporting on Claude organizations. A key created in claude.ai is for your organization only, so it wouldn't match the old key's reach. A cross-organization replacement is created on the API keys page of admin.claude.com (https://admin.claude.com/api-keys), under **Identity and access**. The parent organization must be enrolled in Centralized Management and include a Claude Enterprise organization; otherwise, create a key in each organization. A key with group scopes only needs a parent organization owner or admin, and Compliance API scopes need a parent organization owner. The existing key keeps its cross-organization access, so delete it only after the script's calls succeed with the replacement.